The QuickDesign skill tells Claude to ask the user before spending credit whenever it is unclear whether a video segment needs its own reference image. Its example is a subject who removes sunglasses partway through a shot while the reference shows them on. Claude raises the question in the plan summary, in wording the skill suggests:

"Seg 2 needs glasses-off at the close. Source has glasses on. Generate a glasses-off reference image (~24cr) or trust the action line and risk the reference winning?"

The user then picks.